**Q: Every Zoom Contact Center notes scope ends in `:admin`, correct? I'm generating the list from a template.**

Not all of them. The granular OAuth scopes reference in Claude's Zoom plugin (repository `anthropics/knowledge-work-plugins`) lists the scope for updating a note without that suffix:

```
contact_center:read:list_notes:admin   # list notes, list engagement notes
contact_center:read:note:admin         # get a note
contact_center:update:note             # update a note
```

The two read scopes end in `:admin` as you expected. One of them, `contact_center:read:list_notes:admin`, serves both "List notes" and "List engagement notes". A template that appends `:admin` to every entry would produce an update scope that differs from the one the reference gives for the "Update a note" endpoint.